Claude Code's platform package can be downloaded while `claude` remains a placeholder, because the postinstall step that puts the native binary in place was skipped. Some pnpm configurations cause this, and so does the `--ignore-scripts` flag. One remedy is a reinstall without that flag. The other is to run `install.cjs` manually, after asking permission if the organization limits install scripts:

```bash
# global install
node "$(npm root -g)/@anthropic-ai/claude-code/install.cjs"

# local install, from the folder it was installed to
node node_modules/@anthropic-ai/claude-code/install.cjs
```